The reason for deleting something from a Claude API transcript decides whether to do it. If a secret, personal data or injected text has landed in the conversation, take it out. If the only motive is a lower bill, leave the history alone: on preserved-thinking models such as Claude Mythos 5.2, an edit to an earlier turn invalidates each later `thinking` block. Money-saving deletions (a snip, a pruned old tool result, content dropped after a cache breakpoint) are called prefix surgery. They rank Tier 4, "stop", because nothing works around them.